# Family id or variant id: merchant writes compared

The merchant agent in Anthropic's commerce-agents repository stages back-office writes for a person to approve. For a product with options, a write can name the *family* (the record with `options`) or a *variant* (one purchasable combination). The five kinds of write treat a family id differently.

| Write | Accepts | Result on a family id |
|---|---|---|
| Price update | A variant | The executor holds it and points at the variant ids |
| Restock | A variant | Held in the same way |
| Pause or activate | Family or variant | All variants go off sale, or come back on |
| Promotion | Family or variant | One line per variant, each with its own before and after |
| Content edit | Family or variant | The shared content is edited |

Price updates and promotions both end up per variant, by different routes. A price update is never expanded from the family id, so a request such as "all sizes up 5%" has to be written as one item for each variant. A promotion is expanded, and every resulting line counts toward the items-per-change limit, so a promotion on a three-size family uses three items.

Content edits carry a restriction on the variant side. Where a backend's variants share the family's content fields, the backend refuses those fields on a variant. The repository's retail example behaves this way.

One configuration detail affects price writes in domains where the price field has another name, such as a nightly rate or a fare. That name must be added to `price_bearing_fields` on the merchant config; otherwise the price cap is not checked.